Two developers are building a film-festival guide in which Claude opens venue and screening pages from links. One of them has read that this page-reading ability qualifies for zero data retention and remarks that it must carry the platform's other data-handling eligibility too.

That inference is wrong. The feature is the web fetch tool, added as `web_fetch` to a Messages API request's `tools`, and it has two separate statuses. For HIPAA, it is not eligible. For zero data retention (ZDR), it is eligible, with restrictions applying to Covered Models.

The ZDR status has a further exception by version. `web_fetch_20260209` and later versions are not eligible for Legacy ZDR or EFS ZDR by default, because they use dynamic filtering, where code filters fetched content before it reaches the context window. Setting `"allowed_callers": ["direct"]` turns that filtering off. The HIPAA status is listed as not eligible, with no version exception.